A Kubernetes cluster can host an MCP tunnel for a Claude Enterprise organization, and the setup covers more than deployment, since it also has the team test a tool call. That test serves as a checkpoint when a tunnel marked "This is a beta tunnel" is replaced: the new install is set up beside the old one, under the name `mcp-tunnel-3`, through the test tool call. On Kubernetes, the procedure to follow is the one for Helm.